**Where do I change network access for a Claude Code cloud environment? I opened our team's one and can't edit anything.**

For an environment of your own, open it for editing and use the **Network access** selector in the environment dialog.

Your team's environment sounds like a shared environment, one that an Owner on a Team or Enterprise plan makes available to every member. Shared environments open read-only in that dialog, and this holds for Owners too. To change the network access level of a shared environment, an Owner goes to the **Cloud environments** page in admin settings at https://claude.ai/admin-settings. The Admin role can't open that page, so ask an Owner specifically.